Gabriel manages a university IT group with hundreds of repositories on a GitHub instance it runs itself. He wants a small pilot of Claude Code with the two projects behind the course-registration site, and he worries that the choice of repositories is all-or-nothing or permanent.

It is neither. With Claude Code's GitHub Enterprise Server (GHES) support, available for Team and Enterprise plans, creating the GitHub App and installing it are separate steps. Once the setup has created the app, the admin goes to the GitHub App page on the GHES instance and installs the app on the repositories or organizations that Claude should access.

Starting with a subset and adding more later is allowed. Gabriel can install the app on the two pilot repositories now and extend it to further repositories or whole organizations afterward.